**Shipping a remote MCP server in a container**

Putting a Node-based remote MCP server into a container takes four pieces: the base image `node:20-slim`, a copy of the code, and these two commands:

```bash
npm ci
node dist/server.js
```

Render, Railway, Fly.io or a VPS can run the server, as can any other Node host. For the Python framework FastMCP, the procedure is the same and the base image is a Python one. These steps describe the Express-based TypeScript scaffold in `remote-http-scaffold.md`, a reference of the `build-mcp-server` skill in Anthropic's `mcp-server-dev` plugin.